`log-external-gateway.zoom.us` is the Zoom telemetry host named in repeated CORS (cross-origin resource sharing) errors that can appear when using the Zoom Video SDK for web. The troubleshooting guide in the partner-built Zoom plugin (anthropics/knowledge-work-plugins) describes the symptom as console spam with CORS 531 errors. It rates the impact as usually telemetry-only and says the errors do not block the core session or media.